Every morning Daniel, a backend engineer at a logistics startup, opens Claude Code and types out the same background on how the Output SDK expects things to be done. He would like Claude to have that knowledge of the framework already in place when he asks his first question.

One component of the Output.ai plugin is built for this. Output.ai is a workflow development toolkit for Claude Code, and its Claude marketplace listing says that it includes a SessionStart hook, a hook tied to the start of a session. The hook auto-loads Output SDK conventions. The purpose given in the listing is that Claude understands the framework before the first prompt. With the plugin installed, the conventions are loaded automatically, and Daniel's opening message can go straight to the workflow he is building.